**Letting the agent check with the user midway**

Omar builds a project-scaffolding assistant for a coding bootcamp. When a student's request is ambiguous, he wants clickable choices instead of scraping "A or B?" out of chat text.

The TypeScript Agent SDK has a built-in `AskUserQuestion` tool that asks the user clarifying questions during execution. Its `AskUserQuestionInput` type has a required `questions` array. Each entry has `question`, `header`, a boolean `multiSelect` and `options`, and each option has a `label`, a `description` and an optional `preview`. Three fields are optional: `answers` (`Record<string, string>`), `annotations` (entries with optional `preview` and `notes`) and `metadata` (with an optional `source`).

Omar renders his buttons from this shape:

```typescript
import type { AskUserQuestionInput } from "@anthropic-ai/claude-agent-sdk/sdk-tools";

const sample: AskUserQuestionInput = {
  questions: [{
    question: "Which test runner do you want?",
    header: "Testing",
    multiSelect: false,
    options: [
      { label: "Vitest", description: "Use Vitest" },
      { label: "Jest", description: "Use Jest" },
    ],
  }],
};
```